A score that no longer moves, or a budget that has been used up: those two conditions end the repeated improvement of a Claude-powered app against its eval. Until one of them arrives, each measurement feeds the next edit. Failing cases get read, the codebase gets a change, and the same fixed eval shows whether the number shifted. That measure, read, edit and re-measure pattern is the hill-climbing loop, which the `/claude-api hillclimb` workflow runs.